A developer of a trip-planning assistant on Claude Sonnet 5.5 sends a conversation back unchanged, including Claude's earlier reasoning, and wonders what a healthy response looks like.

Claude Sonnet 5.5 has preserved thinking, so the Claude API verifies that the conversation before each `thinking` block matches what the block's `signature` recorded. With the `thinking-binding-controls-2026-08-01` beta, the response field to read is `input_transformations`. An unedited replay should come back with an empty list:

```text
input_transformations: []
```

This is the result expected from the honest replay in the `--self-test` mode of the probe script `drop_block_probe.py`, which replays a freshly minted thinking block as turn two. An empty list alone does not prove that the check ran. The self-test therefore follows it with an edited replay, which should report a drop.